**Putting a description next to an input's type**

Claude can be shown an explanation beside an input's type in an MCP tool definition:

```json
"hour": {
  "description": "Start hour on a 24-hour clock (2 p.m. is 14).",
  "type": "integer"
}
```

The input remains an integer and gains a sentence on which value to send. In the MCP Python SDK, this output comes from wrapping the type in `Annotated` and adding a Pydantic `Field` that carries the description, using the imports `from typing import Annotated` and `from pydantic import Field`. The parameter is then written as:

```python
hour: Annotated[
    int, Field(description="Start hour on a 24-hour clock (2 p.m. is 14).")
]
```